**From 2,473 to 51,744 input tokens in one turn**

Sending unfiltered tool output to a model can multiply a request's size. In a Claude Cookbook run from November 24, 2025, claude-sonnet-4-6 used traditional tool calling to fetch expenses for eight employees through a mock `get_expenses` tool, which can return several hundred records per person with receipt URLs, approval chains and merchant details. Returning all of it raised input from 2,473 tokens to 51,744 on the following Claude API request. When a third-party tool is this verbose and cannot be modified, Claude can instead filter results with code it writes and runs in the Code Execution environment, a feature named Programmatic Tool Calling (PTC).